An event-planning app has an agent that splits venue research among dozens of helpers. Its developer is about to build a service that hands each helper a copy of the agent's tools and credentials, assuming that the helpers are separate sessions that start with nothing.

For helpers that the agent's script defines, that service isn't needed. On self-hosted Claude Managed Agents, this fan-out is a dynamic workflow (beta): the agent writes a script that starts many agents, and the server runs it in the background. Those agents run as threads of the same session. An agent that the script defines has the tools, credentials and permission policies of the session's agent.

The session's agent is therefore the place to look when deciding what script-defined helpers can reach.